**Q: I assume I need a flag like "async" in my tool's schema so the Claude Messages API knows the result comes later. Where does it go?**

No such flag is needed, and the tool's definition doesn't change at all. A call becomes async through the way you answer it. Reply first with a `tool_result` block whose `status` is `"running"`:

```json
{ "type": "tool_result", "tool_use_id": "toolu_01", "content": "Started job 12. The tests are still running.", "status": "running" }
```

Later, send another `tool_result` block for the same call, with the same `tool_use_id`:

```json
{ "type": "tool_result", "tool_use_id": "toolu_01", "content": "227 passed, 1 failed: test_login" }
```

The one addition to `tools` is the separate wait tool, which async tools require you to declare. Claude calls it when it has nothing else to do or say until a result arrives.